An engineer at a logistics company runs Claude agents in a self-hosted environment, meaning the sandbox runs on the company's own machines. He wants to process queued work and watch the queue from a terminal, and he has begun sketching a custom script for it. The Anthropic CLI, `ant`, already has beta commands that drive and monitor the work queue for self-hosted environments.

There are two groups of them. `ant beta:worker` has the actions `poll` and `run`, and `ant beta:environments:work` has the actions `stats` and `stop`. Both carry the `beta:` prefix, so the CLI sends the right `anthropic-beta` header without help. To see the flags that each one takes, he appends `--help`:

```sh
ant beta:worker poll --help
ant beta:worker run --help
ant beta:environments:work stats --help
ant beta:environments:work stop --help
```